`/rewind` is the Claude Code command for continuing after a denial by Inference hooks, the Claude Enterprise feature in which the organization's AI security server allows or denies each governed request. The user runs it and selects the prompt that first brought the denied content into the conversation. If asked, they choose **Restore conversation**. That prompt returns to the input field, where they edit or clear it. The alternative command, `/clear`, starts over.

```
/rewind
```